The response from Delete project in the Compliance API does not name the chats that the call affected. For a project in the new projects experience, where Claude coordinates tasks in one ongoing conversation, two kinds of claude.ai chats can be affected: chats of an upgraded classic project (a classic project bundles chats) and chats opened from a Cowork session. A Claude Enterprise organization cannot locate them by project membership, because they can sit in any project or in none.